Marisol, a finance analyst at a company on Claude Enterprise, used to open Cowork whenever she wanted Claude to work through a spreadsheet and write a variance memo. One morning she can't find it, and she wonders whether she now has to label her request as a big job.

Her organization has moved to unified Claude, the experience in which chat and Cowork are one. Cowork is part of every conversation now, so there is no separate place to open. Marisol starts a conversation and asks for the memo. She doesn't need to say that it's a task, because Claude decides whether a request needs a quick answer or a bigger task. A quick question still gets a quick answer.

Unified Claude isn't yet available to organizations using zero data retention for Claude Code, the HIPAA-ready configuration, or customer-managed encryption keys.